**Q: I've been told the Synthflow connector can fill a knowledge base with content and hook it up to a voice agent, beyond just creating an empty one. True?**

That's correct. The Synthflow connector in the Claude marketplace, which manages AI voice agents that make and take phone calls, includes knowledge base tools at three levels:

- For the knowledge base itself, it has `create_knowledge_base` and `delete_knowledge_base`.
- For its contents, it has `add_knowledge_base_files`, `add_knowledge_base_item` and `delete_knowledge_base_items`.
- For the link to an agent, it has `attach_knowledge_base_to_agent` and `detach_knowledge_base_from_agent`.

Adding files and adding an item are separate tools. According to the listing, destructive actions like deletions are clearly marked and confirmed, which is relevant to the two delete tools.